Three engineers at an interior design startup pass `terraform.tfstate` around through a folder that the whole company can open. One of them skims the file and finds the styling agent's full instructions there, readable word for word.

This is how the Anthropic Terraform provider (in beta, so breaking changes are expected) records Claude Managed Agents resources. State, Terraform's record of what it manages, keeps system prompts, memory content and inline skill files in plain text. Anyone able to read the state can read that text from resources such as `anthropic_beta_agent`, `anthropic_beta_memory` and `anthropic_skill`.

The state belongs in a backend that is both encrypted and access-controlled, in place of the shared folder. Secrets are handled separately: they go in write-only arguments, whose names end in `_wo`, supplied from variables declared with `ephemeral = true`.